A data engineer supporting a crypto finance team wants to know how Claude Code actually reaches the team's ledger data, and whether she has to find a separate connector. She does not: the TRES Finance plugin bundles the TRES Finance MCP server, located at `https://ai.tres.finance/mcp`. The plugin's `.mcp.json` file holds this connector.

The server provides GraphQL tools for querying and mutating TRES data, so it can change records as well as read them. There are six tools:

- `build_query`
- `execute`
- `get_schema_summary`
- `get_viewer`
- `validate_query`
- `introspect`

Several of the plugin's skills work through this server. For example, `tres-settings-management` views and modifies settings via the TRES MCP GraphQL API.